**A task that changes phase while the conversation continues**

A travel assistant moves from comparing options to booking, and the new phase calls for fresh instructions and a different set of tools. On Claude Sonnet 5.6 the application can add a system message at that point, and it can change the tools through a capability that is in beta. Developers arriving from Claude Haiku 4.5, Claude Sonnet 4, Sonnet 4.5, Sonnet 4.6 or Sonnet 5 gain both of these mid-conversation changes with the upgrade.